**Isn't `strict: true` just a tool option? I figured the CMEK limit on structured outputs wouldn't touch it.**

It does. Setting `strict: true` on a tool counts as structured outputs for this rule. In an organization that uses customer-managed encryption keys (CMEK) on Claude Platform, structured outputs, including `strict: true` on tools, are turned off when used with Claude Fable or Claude Mythos models.

The restriction is tied to those models. With other models, the data that structured outputs store at rest is encrypted with your key. If your CMEK organization depends on strict tools, check whether any of those requests go to a Claude Fable or Claude Mythos model.